**Three credential-safe data paths from MongoDB Atlas to a Claude Managed Agent**

The host-side custom tool, the self-hosted sandbox and self-hosted MCP (Model Context Protocol) are the three data paths for connecting MongoDB Atlas to an agent on Claude Managed Agents. They are called credential-safe because each keeps the MongoDB secret on the developer's side of the boundary. The Claude Cookbook fraud-review example runs its review loop on the host-side custom tool, whose handlers execute `pymongo` in the developer's own process so the credential never leaves it.